**True or false: six claims about Compliance API remote sessions**

Each claim concerns `GET /v1/compliance/apps/sessions/remote` and its messages endpoint, which serve Claude Enterprise organizations.

**1. The list requires an organization ID.** False. Organization-wide scope is the default, so omitting `organization_ids[]` covers every claude.ai organization that the key can read. Passing values, up to 500 of them, restricts the results.

**2. A 404 from the messages endpoint can be temporary.** True. While `status` is `pending`, the session is being provisioned and has no transcript. The 404 lasts until provisioning completes.

**3. Deleted sessions are listed with their own status.** False. They are never returned, and the statuses are `pending`, `active`, `paused`, `archived`, and `failed`.

**4. `created_at` tells you when a Cowork scheduled task ran.** False for a run that continues an existing session, because the timestamp marks the start of the session. Such sessions share the task's owner, so a task that a user created in Cowork produces user-owned sessions that a `user_ids[]` filter for that user matches.

**5. Every agent-owned session names the person who started it.** False. On these sessions `user` is `null` and `agent_id` has the `cagt_` prefix, but `started_by_user` is filled only when a human is recorded. A Claude Tag session can have `null` there.

**6. If a chat continues in a cloud session, the session's transcript can replace the chat record.** False. A chat in the unified Claude experience, cloud part included, is retrieved through the chat endpoints. Its sessions also appear in the remote list as `cowork_remote`, so exporting both repeats most of the work, yet each record can hold content that the other lacks. User messages in the session omit attached files and long pasted text, usually without any sign of them, while the chat lists them in `files`.